# Design note: storing Get Project Usage rows in a reporting table

Our nightly job copies rows from the Claude API endpoint `GET /v1/organizations/analytics/projects`, available on the Claude Enterprise plan to keys with the `read:analytics` scope. These are the schema decisions.

**Key and labels.** Projects are identified by `project_id` (`chan_...`). `project_name` is a nullable label, since unnamed, private, deleted and unresolvable projects all return null. `project_status` is stored as free text because values beyond `active` and `archived` may be added, and it is null for deleted or unresolvable projects. It reflects the state at fetch time and not on the reported day.

**Creation data.** `created_at` is an RFC 3339 timestamp, null when no creation was recorded. `created_by` is an object with `type` (always `"user_actor"`), `email_address` and `user_id`. It is null when no creation was recorded and also when the creator's account no longer exists, so a timestamp may arrive without a creator.

**Counts.** `message_count` is the number of messages users sent in the project on the requested day. `distinct_session_count` covers sessions, meaning the project chat or a thread, with at least one request to Claude. It is nullable because aggregated rows return null where a distinct count cannot be computed. `distinct_user_count` includes anyone who sent a message or started a session or routine that made a request to Claude. In both distinct counts, a failed or cancelled request qualifies only with a list price above zero. Monthly user totals come from a date-range request, which recomputes the count exactly, and not from adding daily rows.

**Money.** `attributed_list_price` is the undiscounted rate-card value of session requests, a decimal string in the minor unit of `currency`, and it does not tie to billed spend. Like `estimated_overage_spend`, it is null when spend reporting is not enabled or spend data is temporarily unavailable. `currency` is an uppercase ISO-4217 code: `"USD"` if either amount exists, otherwise null.